# Code review: a V2 session script on TypeScript Agent SDK 0.2.x

The change under review belongs to a project that still runs on TypeScript Agent SDK 0.2.x and uses the V2 session API.

```typescript
import { unstable_v2_createSession } from "@anthropic-ai/claude-agent-sdk";

const session = unstable_v2_createSession({
  model: "claude-opus-4-7"
});

await session.send("Hello!");
for await (const msg of session.stream()) {
  console.log(msg);
}
```

**Comment 1: the session is never closed.** V2 offers two ways to do it. Declaring the variable with `await using`, which needs TypeScript 5.2 or later, closes the session automatically when the enclosing block exits. The manual alternative is a call to `session.close()`.

**Comment 2: the output is not readable text.** The loop logs whole message objects. For human-readable output, keep only messages where `msg.type === "assistant"`, then join the text blocks in `msg.message.content`. This filter is identical for messages from `query()`, so it survives a migration.

**Comment 3: the send and stream order is right.** `send()` dispatches the message and `stream()` streams back the reply. Because they are distinct steps, any later logic that processes a response before sending a follow-up fits after the loop ends.

**Comment 4: the API has an end date.** V2 was removed in 0.3.142 and is unsupported, so this file will have to move to `query()` before the project leaves 0.2.x.

The revised version:

```typescript
import { unstable_v2_createSession } from "@anthropic-ai/claude-agent-sdk";

await using session = unstable_v2_createSession({
  model: "claude-opus-4-7"
});

await session.send("Hello!");
for await (const msg of session.stream()) {
  if (msg.type === "assistant") {
    const text = msg.message.content
      .filter((block) => block.type === "text")
      .map((block) => block.text)
      .join("");
    console.log(text);
  }
}
```